Generating a lengthy technical manual in one response can call for a larger output allowance than usual. Claude's Message Batches API, which works through Messages API requests asynchronously, offers a beta that lifts the `max_tokens` cap to 300,000. It takes effect on supported models alone, so a batch aimed at Claude Sonnet 5.6 or Claude Opus 5.6 does not get the raised cap. The beta's identifier is `output-300k-2026-03-24`.